**Which random values does the Python PAR example for Sign in with Claude generate, and which ones get sent to Claude?**

It generates three random strings and derives a fourth value for PKCE, the mechanism that pairs a secret verifier with a challenge computed from it:

```python
import secrets
from authlib.oauth2.rfc7636 import create_s256_code_challenge

state = secrets.token_urlsafe(32)
nonce = secrets.token_urlsafe(32)
code_verifier = secrets.token_urlsafe(64)
code_challenge = create_s256_code_challenge(code_verifier)
```

The pushed authorization request (PAR) to `auth.claude.com` includes `state`, `nonce` and `code_challenge`, with `code_challenge_method` set to `S256`. The `code_verifier` is left out of that request. Your back end keeps it and sends it later, together with the authorization code, in the code exchange. Note the different arguments: 64 for the verifier, 32 for the other two. Sign in with Claude is a beta service.